Claude Cowork handles a market sizing task by researching the market, applying the TAM/SAM/SOM framework (total addressable, serviceable addressable and serviceable obtainable market) and generating three coordinated deliverables. In an example about enterprise project management software in North America, `Enterprise_PM_Market_Sizing.pptx` presents the TAM, SAM and SOM results, `PM_Market_Calculations.xlsx` holds all calculations with methodology, and `Market_Sizing_Sources.md` cites all data points.